Kenji is a bootcamp graduate in his first job, adding Zoom connections to a recruiting app. His request to Zoom's token endpoint works, but he is unsure what to keep from the reply and what to show when it fails. The callback example for User Authorization OAuth in the Zoom plugin's OAuth guide covers both. It pulls `access_token` and `refresh_token` out of the response and stores them securely (encrypted) per user, keyed here by the session's user ID:

```javascript
const { access_token, refresh_token } = response.data;

// Store tokens securely (encrypted) per user
await saveUserTokens(req.session.userId, {
  access_token,
  refresh_token
});

res.send('Authorization successful!');
```

The exchange sits inside a `try` block, and an error thrown there produces HTTP 500:

```javascript
} catch (error) {
  res.status(500).send('Token exchange failed');
}
```

Storage is per user because this flow gives every user separate tokens.